Getting the content of a Cowork or Claude Code session is possible in more than one way. Prompts and responses can be captured in the telemetry that OpenTelemetry logging sends to your collector. The option that Anthropic recommends for this retrieval, though, is the Compliance API, which returns retained per-session transcripts on request.